**Reading Claude Managed Agents stream events in C#: how do I tell them apart?**

*I'm new to the SDK. I have a stream object for my session, but I can't see how to loop over it or know which items are tool calls that need a decision.*

Iterate with `await foreach` over `stream.Enumerate()`. Each item wraps a concrete event in `e.Value`, so a pattern-matching `switch` sorts them by type. For tool calls, `e.EvaluatedPermission?.Raw()` gives the permission as a string: "allow", "ask" or "deny".

```csharp
using var stream = await client.Beta.Sessions.Events.WithRawResponse.StreamStreaming(session.ID);
// Send the user message here.
await foreach (var e in stream.Enumerate())
{
    string? permission = e.EvaluatedPermission?.Raw();
    switch (e.Value)
    {
        case BetaManagedAgentsAgentToolUseEvent call when permission == "ask":
            Console.WriteLine($"{call.Name} needs approval");
            break;
    }
}
```

The event types for this beta API are in `Anthropic.Models.Beta.Sessions.Events`.